**Q: A worker in my Claude Managed Agents workflow run asked permission to run a tool, and instead of answering I interrupted the session. Now what happens to that permission prompt?**

It might still be waiting for you. In Claude Managed Agents (beta), `user.interrupt` stops the agent's turn, but tool calls from a dynamic workflow run's threads can remain pending on your client afterwards. Go through them and answer each one. For a call that asks for confirmation, like yours, cancelling means denying it.

Do this before trying to talk to the agent. While the session is `idle` with `requires_action`, a `user.message` returns 400 (with async tools it's usually accepted), so an unanswered confirmation can block the message that would tell the agent to stop or continue its runs.